Consider a company that already protects its own Claude traffic with EFS in one AWS account and now wants to serve Claude to end customers through Amazon Bedrock. Reusing that account is a mistake, because platform setup disables both EFS and Enterprise Data Controls for it. An account with zero data retention should be ruled out too, since the same steps could end that retention status. The company should pick an account with neither property when it sets up as an Enterprise Frontier Safeguards (EFS) platform.